A recipe app's developer moves from Claude Sonnet 5.5 to Claude Sonnet 5.6 and compares usage logs. An identical request reports a different token count, and she suspects that text is being split differently.

The tokenizer, which turns text into tokens, isn't the cause. Claude Sonnet 5.6 has the same one as Claude Sonnet 5.5, Claude Sonnet 5 and Claude Haiku 5.5. What can change is the number of tokens that the API adds for the system prompt and tools.

Counting an isolated recipe wouldn't reveal that difference, since it comes from the other parts of the request. The useful check is to take a few whole requests, with the app's real system prompt and tool definitions included, send them to both models, and compare the token usage.